Developers who build a Unity app against the wrapper APIs of the Zoom Video SDK have a dedicated skill in the Zoom plugin, a partner-built Claude plugin for planning, building and debugging Zoom integrations. That skill handles Unity wrapper integrations for the SDK and is named `zoom-video-sdk-unity`. It can be found in GitHub's anthropics/knowledge-work-plugins repository under the path `partner-built/zoom-plugin/skills/video-sdk/unity/SKILL.md`.